**Whether Anthropic receives web search queries from Claude Desktop on 3P**

How a search query is handled in Claude Desktop on third-party (3P) depends on the inference provider. On a gateway, Claude Models on Google Cloud (Anthropic managed), Claude Platform on AWS, the Anthropic API, or Microsoft Foundry, it is part of the conversation content, so that provider's data handling applies to it. One provider comes with a direct statement that search queries do not reach Anthropic, whichever web search option is configured: Amazon Bedrock.